**Is there a frontmatter field I can't use in a Claude Code plugin skill? I want `context: fork` and `argument-hint` in mine.**

Both are fine. A skill is a `SKILL.md` file of instructions, and its frontmatter is the block of settings at the top. Claude Code accepts every frontmatter field it defines for skills at any level, and plugin skills are included. That covers `context`, `argument-hint`, `when_to_use`, `model`, `effort`, `hooks`, `paths` and the rest.

The restriction starts when the skill leaves Claude Code. Outside it, you can use only the fields in the Agent Skills spec, the open standard that Claude Code skills follow: `name`, `description`, `license`, `compatibility`, `metadata` and `allowed-tools`. Neither `context` nor `argument-hint` is on that list.